Lena runs search for a university's policy library with two indexes: a vector index and a BM25 keyword index. She had Claude write a short description of where each passage sits in its policy, then saved those descriptions in a separate spreadsheet. Search results didn't change, because neither index ever saw them.

In contextual retrieval, the technique taught in Claude Academy's "Claude with Amazon Bedrock" course, the description isn't kept on the side. The context snippet Claude generates is combined with the original chunk text (the passage) to form a single "contextualized chunk." In Python, with `result["text"]` holding Claude's reply, that is `result["text"] + "\n" + text_chunk`. The contextualized chunk is what gets stored, and it goes into both the vector index and the BM25 index. Lena should rebuild both indexes from the merged text.